ZDR, or zero data retention, is something end customers can apply for from the Verification Portal enrollment link on certain platforms. This route holds for a platform that Anthropic has told its end customers apply this way. The enrollment link is the one a Claude Platform developer creates for an end customer's user profile. ZDR comes with conditions of its own and is tracked in its own status field.